**Air-gapped and IT-distributed Claude Desktop deployments**

An air-gapped environment that runs Claude Desktop in a third-party (3P) deployment must have auto-update disabled. Other organizations can make the same choice when they want to decide when each release goes out. Either way, the organization's IT team becomes responsible for distributing every new version of Claude Desktop. The setting behind this arrangement is `disableAutoUpdates` set to `true`, or the **Block auto-updates** switch in the admin console. On Linux, updates of the standard package stop only when Anthropic's apt repository is turned off.